A database tutor wants a realistic example of everything a ticket-tracking tool has to store, beyond the tickets themselves. One worked list appears in `prompts/canopy/BUILD_PLAN.md`, a file in Anthropic's GitHub repository anthropics/riv2025-long-horizon-coding-agent-demo. The repository was built for the AWS re:Invent 2025 demo and is now archived and unmaintained.

The file specifies Canopy, a JIRA-like project management application for agile software teams. Besides projects, it defines ten core data entities: issues, sprints, boards, users, labels, components, comments, an activity log, saved filters and custom fields. Each one has a field list. Labels carry names like "frontend" or "tech-debt", while components carry names like "API" or "Database" and can have an owner in `leadUserId`. The tutor can hand students these descriptions and ask them to trace references such as `projectId` and `issueId`.